The install scope check in the `regulatory-legal` plugin's `cold-start-interview` skill (anthropics/claude-for-legal) applies when the working directory is inside a project rather than the user's home directory. The skill tells Claude to warn once that the plugin may be project-scoped and so can only read files in the current directory. Claude then asks the user to confirm a choice: continue with project scope, which means moving files into that folder, or pause to reinstall user-scoped as described in QUICKSTART.md. When the working directory is the home directory, the check is skipped silently.